`matter.md` is the full narrative intake file that the `/matter-intake` skill of the litigation-legal plugin (anthropics/claude-for-legal) writes to `matters/[slug]/matter.md`, where the slug is the matter's identifier. Its template opens with a work-product header that differs by role. Headings follow for identification, conflicts, risk triage, materiality, outside counsel, internal owners, legal hold, key dates, initial theory and open questions. The file ends with a seed documents table:

```markdown
| Doc | Path / pointer |
|---|---|
| [e.g., complaint] | [path or "not yet shared"] |
```